**Giving commands more time in Claude Code cloud sessions**

If builds or installs regularly outlast the 2-minute default wait in Claude Code cloud sessions, change the timeouts once for the whole cloud environment. The values are expressed in milliseconds, so a 10-minute default is written as `600000`. Open the environment's list of environment variables and add `BASH_DEFAULT_TIMEOUT_MS=600000` to get that default. The second variable for raising command timeouts, added in the same place and in the same unit, is `BASH_MAX_TIMEOUT_MS`.